An online furniture store handles customer questions in Zendesk. Its developer wants the help desk itself to start the sorting of each ticket, so that his code never has to ask whether anything has arrived.

The design that matches is a push-based integration of Claude ticket routing. In it, the support ticket system, Zendesk in this case, triggers his code by sending a webhook event, which is a message one system sends to another's endpoint when something happens. The sequence has three steps:

1. Zendesk sends a webhook event to the routing service.
2. The routing service classifies the ticket's intent with the Claude API.
3. The service routes the ticket according to that intent.

To build it, he wraps his classification script in a service and exposes a public endpoint where the webhook events can arrive.